Switching a self-summarizing Claude API message thread to Claude Sonnet 4.5, Claude Opus 4.5, or Claude Haiku 4.5 breaks it, because these models don't support threshold compaction (beta) and the API rejects the compaction setting on them with a 400 error. On a supported model the reverse mistake draws the same status: passing back a `compaction` summary block with the setting removed. Every request holding that block needs the `compact_20260112` edit.